Anthropic's case study on Crunched, the AI Excel analyst for power users in finance and consulting, described how senior dealmakers responded to the product. It said that the ability to economically pursue inherently valuable analyses earlier and more comprehensively resonated with senior dealmakers across finance and consulting. The case study tied this ability to Crunched's use of Claude Opus 4.5.